**Command to open an investigation in the claude-for-legal employment plugin? And I assume it fails unless I type the allegation in.**

The command is `/employment-legal:investigation-open`, and it doesn't fail without a description. The `investigation-open` skill in Anthropic's `employment-legal` plugin accepts an optional short description, shown in its argument hint as "[brief description of the allegation]". With one, the call looks like this:

```
/employment-legal:investigation-open
Harassment complaint filed against a manager in the Austin office.
```

You can also run the bare command, and the skill will ask you for details:

```
/employment-legal:investigation-open
```